**Is customer-facing Enterprise Frontier Safeguards limited to the Fable models, or do Opus, Sonnet and Haiku count too?**

All four families are represented. Offering Enterprise Frontier Safeguards (EFS) to customers, a beta feature, supports these Claude model IDs:

- **Fable:** `claude-fable-5-2`, `claude-fable-5-1`, `claude-fable-5`
- **Opus:** `claude-opus-5-6`, `claude-opus-5-5`, `claude-opus-5`, `claude-opus-4-8`, `claude-opus-4-7`, `claude-opus-4-6`, `claude-opus-4-5-20251101`
- **Sonnet:** `claude-sonnet-5-6`, `claude-sonnet-5-5`, `claude-sonnet-5`, `claude-sonnet-4-6`
- **Haiku:** `claude-haiku-5-5`, `claude-haiku-4-5-20251001`

That makes three Fable, seven Opus, four Sonnet and two Haiku models. Eligible customers can use them with their safety data in a bucket held by your company or by the customer, provided Anthropic has approved your company to offer EFS.